**Q: I got three tool calls in one response from the Claude browser use tool. Bug?**

That is expected. With the browser use toolset (`browser_toolset_20260801`) on the Claude API, a single assistant turn can hold one `tool_use` block or several, and the response's `stop_reason` is `tool_use` either way.

Several blocks in one turn are called a batch action. A typical one fills in a search: `left_click` on the search box, then `type` to enter the query, then `key` to press Enter. Each of these is a member tool, one of the individual operations in the toolset, and each gets its own block.

A batch has the same response shape as parallel tool use, but your application runs its blocks in order, not concurrently.